Knowledge workers and engineers can both be covered by a single deployment, according to Anthropic: Cowork handles the knowledge work, Code handles the engineering, and both come through the Claude desktop app. Anthropic made this point, together with the statement that Claude Cowork is now generally available, in its on-demand webinar titled "Deploying Claude Cowork across the Enterprise — with PayPal."